A 400 error whose `error.details.error_code` reads `feature_unsupported_on_platform` is what a Claude Managed Agents client on Amazon Bedrock (beta) can get after trying to define an outcome. The code appears only when the error has details, but the request fails either way, because outcomes are unavailable on Bedrock. The event that causes this failure is `user.define_outcome`.